**Q: So if my project uses Sentry and Docker, claude-automation-recommender has MCP servers in mind for those too, not just databases?**

That's right. Besides its database and documentation picks, the claude-automation-recommender skill in Anthropic's claude-code-setup plugin maps these codebase signals to MCP servers, which connect Claude Code to external tools:

- Sentry error tracking: Sentry MCP, for error investigation.
- Docker containers: Docker MCP, for container management.
- A GitHub repository: GitHub MCP, for issues, PRs and actions.
- Linear for issues: Linear MCP, for issue management.
- AWS infrastructure: AWS MCP, for cloud resource management.
- A Slack workspace: Slack MCP, for team notifications.
- Memory or context persistence: Memory MCP, for cross-session memory.

A general report still lists only the top 1-2 per category unless the user asks specifically about MCP servers.